Omar administers one regional division of a manufacturer and holds an Admin API key with the `read:connectors` scope. He tries to see whether a sister division lets people ask for a certain connector, passes that division's ID, and gets 404.

His key cannot look there. On the Claude API's Get Connector Request Block endpoint, which retrieves the block that stops members from asking for one directory connector, only a `read:compliance_org_data` or `read:org_audit` key created for all of a parent organization's linked organizations may name a child organization in `organization_id`. Any other key may pass only its own organization's ID, and another organization returns 404.

Requests need `anthropic-beta: ce-connectors-2026-09-16`. The Connectors API is a beta for Claude Enterprise organizations only, unavailable to Claude Platform (Claude Console) organizations or with HIPAA readiness enabled.